**Worked example: will a 650,000-word archive still fit after leaving Claude Opus 4.6?**

An editor loads a 650,000-word archive into a single Claude Opus 4.6 request and wonders whether a current model would hold it too.

**Step 1: compare windows in tokens.** They match. Claude Opus 4.6, Claude Opus 5.6, Claude Fable 5.2, Claude Sonnet 5.6, and Claude Haiku 5.5 each offer a 1M-token context window and 128K maximum output.

**Step 2: convert tokens to words.** The tokenizer, which splits text into tokens, changed with Claude Opus 4.7. Earlier models such as Claude Opus 4.6 fit about 750k words in 1M tokens, so the archive occupies around 87% of the window (650 / 750). On the current tokenizer 1M tokens is roughly 555k words, or 2.5M Unicode characters. The same archive would need about 117% of the window (650 / 555) and has to be split. Both conversions are approximate.

**Step 3: weigh what the move brings.**

| Model | Input / output per million tokens | Reliable knowledge cutoff |
| :--- | :--- | :--- |
| Claude Opus 4.6 | $5 / $25 | May 2025 |
| Claude Opus 5.6 | $4 / $20 | October 2026 |
| Claude Fable 5.2 | $8 / $40 | June 2026 |
| Claude Sonnet 5.6 | $2 / $10 | October 2026 |
| Claude Haiku 5.5 | From $0.10 / $0.50 | June 2026 |

The reliable knowledge cutoff marks how far a model's knowledge is at its most extensive and reliable. It differs from the training data cutoff, which for Claude Opus 4.6 is August 2025.

**Result.** Claude Opus 5.6 has lower per-token prices and more recent knowledge, but the archive takes two requests on the current tokenizer.